By default, a custom skill uploaded for Claude Managed Agents (beta) gets its display name from the `name` field of `SKILL.md`, the file that every custom skill directory contains. Setting a label explicitly, at most 255 characters long and with no requirement of uniqueness within the workspace, is done through the optional `display_name` field at creation. That field appears as `DisplayName` in C# and Go and as `displayName` in Java and PHP.